Running several local development instances can become a constraint very quickly at a company with as many services, databases and message queues as Ramp. Add "the latest models," which in his view require much less hand-holding, and one Ramp executive shifted toward background sessions, fanned out mostly to gather context on questions like a service's memory spike. Hands-on coding, closer debugging and work needing more services or context on his machine still usually happen in local Claude Code. Ramp CTO Rahul Sengottuvelu gave this account to Boris Cherny on Office Hours.